**Web pentester here. I think I've got an XSS on an Anthropic system. Model Safety Bug Bounty, right?**

That's the wrong channel. The Model Safety Bug Bounty Program is limited to biological jailbreaks of Anthropic's Constitutional Classifiers, so it concerns model behavior and not infrastructure. Technical vulnerabilities that may exist in Anthropic's information systems are handled under Anthropic's Responsible Disclosure Policy, and that is where your report belongs. XSS is one of the listed examples, along with misconfigurations, cross-site request forgery (CSRF), privilege escalation attacks, SQL injection and directory traversal attacks. If you later find a jailbreak on a non-biological topic or some other model safety issue outside the bounty's scope, that goes to a separate place, the Model Safety Disclosure Program.